**Design note: adapting the financial services plugins to one firm**

*Context.* Anthropic's financial services plugins are open source. They extend Cowork, a mode of the Claude Desktop app, for financial modeling, equity research, investment banking, and private equity, and they work in Claude Code as well. They are starting points that a firm is expected to shape around its own workflows.

*Mechanism.* Each plugin consists of Markdown and JSON files. A firm customizes a plugin by editing those files directly, which calls for neither code nor infrastructure.

*Four places to make changes.*

1. **House language and standards.** Skill files, which hold the content of the plugins' Skills, can take the firm's terminology, processes, and formatting standards.
2. **Data sources.** MCP (Model Context Protocol) connectors link Claude to third-party data. The financial analysis core plugin includes connectors for providers such as Daloopa, Morningstar, S&P Global, FactSet, Moody's, MT Newswires, Aiera, LSEG, PitchBook, Chronograph, and Egnyte. A firm can swap these or add others so that they point at its specific providers.
3. **Method.** Workflow instructions can be adjusted to reflect how the team does its analysis.
4. **Slides.** This change is made with a command. Running `/ppt-template` teaches Claude the firm's branded PowerPoint layouts.

*Constraints.* A connector may need a separate subscription or API key from its provider, so the firm should ask each provider what access requires. Customization also leaves the review requirement in place: a qualified professional should always review AI-generated financial analysis before it is used in decision-making.